**Q: I've done trademark work for years, so I'm picky about coverage. How much data does Haloo actually search, and does it catch more than exact name matches?**

According to Haloo's listing in the Claude marketplace, Haloo scans hundreds of millions of records across live global trademark registries. It says the search uses 62 retrieval algorithms, and that these identify five kinds of conflict: identical, phonetic, visual, conceptual, and related. Exact matches are therefore only one category. By Haloo's account, marks that resemble yours in sound, appearance, or concept are also within scope. Bear in mind that although the registries are global, each Haloo Trademark Clearance search covers one mark in one jurisdiction.